Writing a local copy of a Claude Files API file takes three steps in TypeScript: request the file by ID, turn the response's array buffer into a `Buffer`, and write that buffer to a path. Steps two and three use `Buffer.from` and `fs.promises.writeFile`. Step one is `client.files.download` in Anthropic's SDK (0.119.0 or newer, out of beta).

```typescript
import Anthropic from "@anthropic-ai/sdk";
import fs from "fs";

const client = new Anthropic();

const response = await client.files.download("file_011CNha8iCJcU1wXNR6q4V8w");
const content = Buffer.from(await response.arrayBuffer());
await fs.promises.writeFile("output.txt", content);
```